# Worked Example: Scoping Bash in a Pull Request Command

Suppose a team wants a Claude Code slash command that walks through a pull request. The Workflow Pattern from the command-development skill in the plugin-dev plugin (anthropics/claude-plugins-official) provides one:

```markdown
---
description: Complete PR workflow
argument-hint: [pr-number]
allowed-tools: Bash(gh:*), Read
---

PR #$1 Workflow:

1. Fetch PR: !`gh pr view $1`
2. Review changes
3. Run checks
4. Approve or request changes
```

The PR number arrives as `$1`, the first argument. The `!` with backticks runs `gh pr view` inline to fetch the pull request, after which Claude reviews the changes, runs checks, and either approves or requests changes.

The `allowed-tools` line, which names the tools the command may use, follows the skill's first best practice for bash: limit the scope, writing something like `Bash(git:*)` and not `Bash(*)`. The other three practices are to avoid destructive operations, to consider what happens when a command fails, and to keep commands fast, since long-running ones slow invocation.

The skill's Review Pattern applies the same narrowing to git. It declares `allowed-tools: Read, Bash(git:*)` and lists the changed files with ``!`git diff --name-only` ``. Claude then gives specific feedback on every file for code quality and style, potential bugs, test coverage and documentation needs.

If the `gh pr view` step fails, the skill's checks for bash execution apply: confirm that `allowed-tools` includes Bash, verify the syntax inside the backticks, try the command in a terminal first, and check for required permissions. Should the team later add an `@` reference to include a file and find it failing, the checks are the `@` syntax, a valid path, an allowed Read tool, and an absolute or project-relative path.